**Within a run and between runs: two timescales for long-lived Claude agents**

An agent that works over long periods faces one problem inside a single task (how to spend tokens) and another across tasks (what to remember). Claude Platform releases of April and May 2026 addressed them with separate features.

**Inside one run.** Claude Opus 4.7 received two controls on April 16, 2026. The `xhigh` effort level, positioned between `high` and `max`, was tuned for long-running agentic and coding work of more than 30 minutes with token budgets in the millions, and it worked without a beta header. Task budgets were in beta and needed `task-budgets-2026-03-13`. A task budget gave Claude Opus 4.7 an advisory token figure for the entire agentic loop: thinking, tool calls, tool results, and output. The model watched a running countdown, prioritized accordingly, and finished gracefully as the budget was used up.

**Across many runs.** Claude Managed Agents, Anthropic's managed agent harness, gained memory in beta on April 23, 2026 under its standard `managed-agents-2026-04-01` header. Dreams followed on May 6, 2026 as a research preview that required an access request and the `dreaming-2026-04-21` header. A dream took two inputs, an existing memory store and past session transcripts. It produced a reorganized memory store that merged duplicates, replaced stale entries, and surfaced new insights.

**Matching complaint to feature.** "My Claude Opus 4.7 agent spends everything on early exploration and never wraps up" points to a task budget. "My Managed Agents memory store holds the same note five times, and two are out of date" points to a dream.